Everything in a bakery-ordering product lives in Git except the agent that condenses wholesale orders. Its setup is recorded in a wiki note that someone updates by hand, and the developer wants it in the same repository as the code.

The `ant` CLI offers `ant apply` for managing resources as code. With it, agents, environments and other Claude Managed Agents resources are kept as files in a repository, where they can be version-controlled like the rest of the project. An agent might live at a path such as `./agents/summarizer.md`.

After `ant apply` has run, the agent and environment IDs are read from `claude-lock.json`, in which every entry under `resources` is named after its file and carries an `id`. Those IDs go to `ant beta:sessions create` through `--agent` and `--environment-id` to run the applied agent from the shell.